The Claude Platform and Claude Enterprise both have HIPAA-ready options from Anthropic. The Claude Platform gives developers access to the Claude API for building products and agents, and Claude Enterprise deploys Claude to an organization's employees. In each case the arrangement involves a BAA (business associate agreement): healthcare customers on the Claude Platform can sign one, and the HIPAA-ready configuration of Claude Enterprise is available with one from Anthropic.